A past rotation of the encryption key, done because the key might have leaked, adds a task to your next upgrade of self-hosted Claude Managed Agents. It doesn't matter how long ago the rotation happened. Once the database backup has completed without errors, and while the new release hasn't yet been started on Kubernetes or Docker Compose, replace the signing key.